**Q: I've been using Claude Code with another account for months. My employer just gave me an Enterprise seat that includes it. Do I need to reinstall to switch over?**

A reinstall isn't needed. When Claude Code is already logged in with a different account, the `/login` command lets you select a different login method. Start a session by typing `claude` in the terminal, then run:

```
/login
```

Choose "Claude account with subscription", which takes you to an OAuth prompt. Select your Team or Enterprise plan there and click "Authorize". Should the account you want not appear as an option, log out with `/logout`, run `claude update`, fully restart the terminal and run `claude` again.